The only developer at a community theater's ticketing nonprofit has stitched together loose code fragments into something that half runs on her laptop. She would rather begin from a whole application that uses the Claude API and can actually be put on a server, so that she can see how the pieces sit together.

Anthropic's Quickstarts are that starting point. They are applications built with the Claude API, and they are deployable, which is what sets them apart from isolated fragments. They live in a GitHub repository named `claude-quickstarts` under the `anthropics` account:

```
https://github.com/anthropics/claude-quickstarts
```

She can visit the repository, look through the applications it holds, and pick one to study or deploy. Since the Quickstarts are on GitHub, github.com is the place to look for them, not platform.claude.com.